**Bringing along what Cowork noted earlier**

A logistics coordinator worked for months in Claude (third-party), the version of Claude Desktop that ran on her company's third-party setup, and Cowork kept notes there as she worked. She now wants those notes in her Claude memory, and she has started retyping what she remembers by hand.

The import from Claude (third-party) covers this. Claude Desktop v4.4212.0 (2026-10-29) added Cowork's notes to that import. She opens Settings > Import, which shows the notes that Cowork kept in Claude (third-party) and can add them to her Claude memory.

Conditions apply. The notes appear only where device management turned the import on and no HIPAA restriction applies, and adding them to Claude memory works only where memory import is available. If device management has not turned it on, the person who manages her device is the one to ask.